**Decision guide: where does a late operator instruction go in a Claude API request?**

An application sometimes needs to tell the model something new in the middle of a conversation. The Claude API offers three places for that text: the top-level `system` parameter, a mid-conversation system message (a `role: "system"` entry inside `messages[]`), or a `<system-reminder>` block written as text in a user turn. Make the choice ahead of time from two values the application already knows, the model ID and the platform. Sending a system message and catching the error is not the way to detect support.

**Is the model on the supported list, on a platform that offers the feature?** Send the `role: "system"` message. No beta header is required. The supported models by family are:

- Opus: Claude Opus 4.8, Claude Opus 5, Claude Opus 5.5, Claude Opus 5.6
- Fable: Claude Fable 5, Claude Fable 5.1, Claude Fable 5.2
- Mythos: Claude Mythos 5, Claude Mythos 5.1, Claude Mythos 5.2
- Sonnet: Claude Sonnet 5.5, Claude Sonnet 5.6
- Haiku: Claude Haiku 5.5

**Is the model Claude Sonnet 5?** Mid-conversation system messages are unavailable there. Use top-level `system`.

**Is support missing on the model or platform?** The general fallback is a `<system-reminder>` block in a user turn.

The `role: "system"` message and the `<system-reminder>` block behave the same way for prompt caching, so caching does not decide between them. Prompt injection does. Anything able to write to user-visible input can forge text inside user or tool content, including a fake reminder. The `role: "system"` channel cannot be spoofed that way, which makes it the better option wherever it is available.